The Ploy plugin for Claude, which connects to the Ploy AI marketing platform, lists a set of named tools in its Claude marketplace entry. Thirteen of them are shown here, and the plugin has other tools beyond these. Every name in this group begins with the prefix `ploy_`.

```
ploy_start
ploy_stop
ploy_send
ploy_answer
ploy_questions
ploy_read
ploy_mark_read
ploy_get
ploy_list
ploy_update
ploy_delete
ploy_recover
ploy_upload
```